**Q: Materiality options in `/matter-intake`? And what extra detail does each one need?**

There are four. The materiality step of the `/matter-intake` skill, from the litigation-legal plugin in anthropics/claude-for-legal, classifies a matter against the house thresholds set in the plugin's config file, `~/.claude/plugins/config/claude-for-legal/litigation-legal/CLAUDE.md`:

```
reserved | disclosed | monitored | none
```

Two of the values trigger follow-up questions at this step. For `reserved`, the skill records the reserve amount and whether finance has been notified. For `disclosed`, it records the filing and the footnote location. In the written `matter.md` file, a classification of `none` is accompanied by the reasoning for it.